Detectors D7, D15, D16 and D17 of the anthropics/healthcare fraud-detection skill run on utilization and enrollment tables from the data.cms.gov catalog. D7 has two inputs: annual Part B utilization benchmarks (`partb_by_provider*`, `psps`, `partb_by_geography`) and the monthly PECOS enrollment and specialty map (`ffs_enrollment`, `taxonomy_crosswalk`). D15 uses annual DMEPOS utilization in `dmepos_by_supplier` and `dmepos_by_referrer`. D16 uses annual Part D prescribing in `partd_by_provider`. D17 uses the semiannual `market_saturation_county`, which compares provider density with beneficiaries.